**Q: I annotate everything. Which Python SDK types fit the lists in an agent loop that reminds Claude to send updates?**

**A:** Use the beta types, since the loop calls `client.beta.messages.create`. Anthropic's Python example of the quiet-agent reminder, a beta pattern that asks a silent Claude agent for a progress update, annotates three lists:

```python
tools: list[BetaToolParam] = [...]
messages: list[BetaMessageParam] = [
    {"role": "user", "content": "Find out why app.py fails at startup."}
]
results: list[BetaToolResultBlockParam] = []
```

`BetaToolParam` describes each tool definition, `BetaMessageParam` each entry in the conversation, and `BetaToolResultBlockParam` each `tool_result` block collected during a step. The request in that example sets `model="claude-opus-5-6"` and `max_tokens=16000`, and passes the betas `thinking-display-updates-2026-08-18` and `mid-conversation-system-clear-at-2026-08-21`.